A hospital operations director is preparing for a planning retreat, and her board has asked where artificial intelligence is going. She already has product manuals. What she lacks is opinion from people who build and run these systems.

Perspectives, a resource collection on claude.com, gathers that kind of reading: ideas and points of view on where AI is headed, from builders and leaders thinking through what comes next. She can open it at claude.com/resources/perspectives and scan the dated articles. One from Sep 29, 2026 features Arnab Bose, Chief Product Officer at Asana, on running AI agents as teammates with scoped roles and shared memory. Another, "Deploying AI from pilot to production" (Sep 14, 2026), is a guide written with Accenture that shares seven considerations for taking enterprise AI from pilot to production.